**Seeing, clicking and typing on a desktop with Claude**

Suppose a process involves looking at the screen, clicking a link, filling in a form, switching to another browser tab or application, and then checking the result visually before the next step. Claude can handle each part. Screenshots show it the current screen, it clicks buttons and links, it enters text, and it moves between apps and tabs through several steps that depend on visual feedback. These abilities come from Claude's computer use feature.